The `inference.provider` setting accepts five values on a self-hosted Claude Managed Agents server: `anthropic`, `bedrock`, `vertex`, `foundry`, and `gateway`. The value names the destination that receives the server's model calls. Its environment variable is `CMA_INFERENCE__PROVIDER`, and its default is `anthropic`. Many other inference settings work only with certain values. For example, `inference.api` applies to `bedrock` alone, and the `inference.gateway` settings take effect only with `inference.provider: gateway`.